Dmitri, a technical writer, keeps a permission rule in Claude Code that allows a whole family of skills by their shared name prefix. He installs a plugin whose name matches that prefix and is unsure whether his rule covers its skills.

It depends on the name and the version. Claude Code 2.1.282 changed these two allow rules to cover only skills synced from claude.ai, not plugins or other skills that merely use such a name:

```
Skill(anthropic-skills:*)
Skill(claude-ai:*)
```

Claude Code 2.1.283 then reverted the reservation of the `claude-ai` name, so `Skill(claude-ai:*)` rules are ordinary prefix rules again. That revert named only `claude-ai`. If Dmitri's rule is `Skill(anthropic-skills:*)`, it covers his synced skills and leaves out the similarly named plugin. If it is `Skill(claude-ai:*)`, it had that narrow meaning in 2.1.282 and matches by prefix in 2.1.283.